Someone who needs to apply the six IRRBB (interest rate risk in the banking book) shocks of the BCBS (Basel Committee on Banking Supervision), or to simulate net interest income (NII) and economic value of equity (EVE), will find those tasks named on a plugin page in the Claude marketplace at claude.com. The same page mentions models for prepayment and for non-maturity deposits (NMD), funds transfer pricing (FTP), repricing gap and duration gap. By the listing's own description, these belong to the functions run by `pyvar-alm`, the skill in the Pyvar Alm plugin.